# Old habits and new ones: the Claude Science app compared with Claude Science in Claude

Claude Science (beta) now lives in a Claude chat, and several routines from the standalone app work differently there.

| Task | In Claude |
|---|---|
| Opening Claude Science | Use it in a chat instead of a separate app. |
| Running code | It runs in the cloud by default. |
| Returning to an idle chat | Data in memory may be cleared sooner. Files are kept, but Claude may rerun code to load the data again. |
| Giving access to a folder | Add it from the + menu in the Claude desktop app. |
| Setting Auto or Manual | Choose it in the chat box. |
| Approving connector actions | Choose "Always allow" when Claude asks, or set it in Plugins or Customize > Connectors, whichever the sidebar shows. |
| Opening a side chat or typing `/btw` | This is not available yet. |
| Drawing a molecule | On a computer, ask Claude for a molecule file, open it, and select **Edit**. Select **Done**, then **Save**, to have Claude save the edit. |

The three permission rows (folders, Auto or Manual, and connector actions) need attention after a move, because permissions given to the app don't carry over to Claude and have to be granted again.

Team and Enterprise members may see less than the table shows. Their admin may limit the permission options, and some features, such as searching scientific databases and connecting to remote compute, may not be available for their organization.